A platform lead runs every company service as interchangeable cloud instances that can be added or replaced freely. One older Model Context Protocol (MCP) server does not fit the pattern: a fresh instance cannot make sense of a call from a client that began talking to another instance. He wants to name the root cause in a ticket.

SEP-2575, "Make MCP Stateless", created on 2025-06-18, states it directly. In stateful MCP, a server must retain session state from previous requests in order to understand the ones that follow. That directly opposes the design of modern cloud-native systems, which favor stateless services for resilience and scalability. The SEP's remedy was to remove the state-establishing initialization handshake. His ticket should link the current MCP specification for requirements, because the Final SEP omits later changes.